To see or change from code which GitHub repositories a Claude Tag Bundle lists for Claude to use in Slack, a Claude Enterprise organization needs two operations: a get and an update. The Python SDK call below performs the update, replacing the write access list and keeping the read-only list. It uses an Enterprise Admin API key, stored in `ANTHROPIC_API_KEY`, with `write:claude_tag`.

```python
client = anthropic.Anthropic()

result = client.beta.organization.claude_tag.bundles.repositories.update(
    "capp_011CZkZjLP1cWxj5EtMmdgbq",
    repositories=["acme-labs/*", "acme/api", "acme/web"],
)
```

Both operations belong to the Bundle repositories endpoints in the beta Claude Tag API.